Working out which GitHub repositories an @Claude session was granted through policy bundles means taking the union of the grants from all bundles that apply to it. If one bundle covers one repository and a second covers another, the session gets both. Each grant names specific repositories and provides read access, with write access as an option. The `config-guide` skill of `claude-tag-troubleshoot`, in `anthropics/claude-tag-plugins`, describes these grants as the GitHub repository permissions of an identity profile.